**Isn't Claude Platform on AWS just another name for Claude on Amazon Bedrock?**

They're different services. Claude Platform on AWS serves the first-party Anthropic API on AWS infrastructure, at `aws-external-anthropic.<region>.api.aws`. It takes first-party model IDs, it honors `anthropic-beta` headers as they were sent, and it serves `count_tokens`. For those reasons, none of the Bedrock-specific translation applies to it.

The Claude apps gateway treats the two as separate upstream providers in `gateway.yaml`: `bedrock` for Amazon Bedrock and `anthropicAws` for Claude Platform on AWS. The `anthropicAws` provider requires Claude Code v2.1.198 or later on the gateway.